**Q: My project really needs a sandbox exception that's in our repo settings, but Claude Code acts as if it isn't there, and I never saw a warning. What now?**

The silence is normal: developers might see no notice when Claude Code ignores a repository entry. On v2.1.285 or later, Claude Code ignores some loosening entries in `.claude/settings.json` and `.claude/settings.local.json` if managed settings set `sandbox.enabled` to `true` and either `sandbox.network.allowManagedDomainsOnly` is `true` or `sandbox.allowUnsandboxedCommands` is `false`. Entries in `allowedDomains` and `excludedCommands` are examples.

The remedy is to move the entry out of the repository and into managed settings, so ask whoever maintains your organization's Bash sandboxing policy to add it there.